What is still missing from an element chart is collected in one place: each `gap`, `needs-evidence` or `needs-discovery` row, together with what it still requires, goes on the `_gaps` sheet. Patent charts need two further records that civil charts do not get. The element decomposition goes on `_claim-parse`, and disputed terms with their assumed constructions go on `_constructions`. All three sheets are defined by `/claim-chart`, a skill in the litigation-legal plugin of Anthropic's claude-for-legal GitHub repository.